**Q: We rotate support leads, and I want customers to get a consistent write-up no matter who handled the outage. I've built an incident review skill in Claude Cowork. What now?**

Share it with your teammates. A custom skill such as `/incident-review`, saved from your own task in Claude Cowork, carries your postmortem template, your tone guide and your SLA-credit language, meaning the wording you use for service-level agreement credits. Once the other leads have that skill, every incident gets the same customer document, whichever support lead happened to be on shift.